**Starting a Python project with Pinecone in Claude Code**

Someone beginning a Python project on the Pinecone vector database can have AGENTS.md files generated, the project initialized, and a Python tutorial presented to walk through, all from a single command in Claude Code. That command belongs to the Pinecone plugin for Claude Code, and it is the quickstart slash command:

```
/pinecone:quickstart
```